**Q: How would I declare a new kind of stored data, say meetings, under the UI state design for the Claude Agent SDK email agent demo?**

You would write a TypeScript file that exports a `UIStateTemplate` under the name `config`. This comes from the demo's undated UI State and Components Specification, which is a proposal. A template has a required `id`, `name` and `initialState`, and an optional `description`. The generic `T`, which defaults to `unknown`, types the initial state.

```typescript
interface UIStateTemplate<T = unknown> {
  id: string;
  name: string;
  description?: string;
  initialState: T;
}

export const config: UIStateTemplate<MeetingCalendarState> = {
  id: "meeting_calendar",
  name: "Meeting Calendar",
  description: "Tracks events and meetings",
  initialState: { events: [] }
};
```

Here `MeetingCalendarState` is the type of the calendar's data, which starts as an empty list of events.